For months, a quiz generator for driving schools has built its own requests to Amazon Bedrock's `InvokeModel` API, with hand-written code for credentials and parsing. Its maintainer would like to replace that layer with a typed C# client for Claude.

`AnthropicBedrockClient` fits this case. It comes in `Anthropic.Bedrock`, the NuGet package that adds Amazon Bedrock support to the Anthropic C# SDK, and it targets the `bedrock-runtime` endpoint and its `InvokeModel` API.

```bash
dotnet add package Anthropic.Bedrock
```

The client accepts credentials in either of two forms. One is `AnthropicBedrockCredentialsHelper.FromEnv()`, and the other is explicit credentials supplied by the application.

The same package also contains `AnthropicBedrockMantleClient`, which is meant for the `bedrock-mantle` endpoint. Since the quiz generator stays on `bedrock-runtime`, the Mantle client isn't the one to use.